For a copyright matter in which the accused material is hosted content, a DMCA takedown is the enforcement route that Claude offers to prepare, through the `/ip-legal:takedown` command. That offer also requires that the triage point toward an assertion and that the posture in the user's practice profile support one. The rule belongs to `/infringement-triage`, a skill in the ip-legal (IP Counsel) plugin of Anthropic's claude-for-legal repository.